**Q: I switched a plugin on in my claude.ai account in the middle of a Cowork session running in the cloud. Do I have to throw the session away and start over?**

Not right away. When you turn a plugin on or off for your claude.ai account during a Cowork session that runs in the cloud, keep working in that same session first. Send a few more messages and see whether the change shows up. If nothing is different after those few messages, start a new session. In Cowork, Claude Code downloads synced plugins (the ones enabled on your claude.ai account) into the session's own environment when the session starts. This advice is for cloud Cowork sessions, and Claude Code terminal sessions follow different timing.